# Troubleshooting: Claude Code connections after version 2.1.326

These entries cover network and messaging behavior that changed in Claude Code 2.1.326 (November 16, 2026).

**Symptom: Remote Control stops with an error behind a proxy.**
Remote Control links a Claude Code session to your phone or browser. In 2.1.326 its requests through a proxy moved to a CONNECT tunnel. A proxy that refuses CONNECT stops Remote Control with an error, so check whether yours permits that method.

**Symptom: the Remote Control debug logs are not where they used to be.**
The release sent the session debug logs that Remote Control writes under `--verbose` to a new folder. List it with:

```bash
ls ~/.claude/child-logs/
```

**Symptom: Claude's message to a session on another machine is refused.**
Check which credentials the sending session uses. Version 2.1.326 began refusing these messages when the session uses an API key, an auth token, a profile or a workload identity while a saved claude.ai login is also present. The condition is that combination of one of the four credentials beside the saved login.

**Symptom: an HTTP hook's `Content-Length` value never takes effect.**
This is intended. HTTP hooks, the hooks that send a request and carry a `headers` setting, were changed to ignore both `Content-Length` and `Transfer-Encoding` in that setting. The body of the request determines its length, so editing either header in the hook's configuration changes nothing.